Astronomer Data Agents, a Claude plugin with 22+ skills for Apache Airflow and Astronomer, lets those skills start in two ways. Its marketplace listing explains that skills are invoked automatically based on the user's prompts. The listing also says that the user can trigger them directly. Either route leads to the plugin's skills for work such as debugging pipelines or profiling tables.